Time to first token (TTFT), the wait before any response appears, came down to one thing for the phone line in the Claude Cookbook latency optimization eval (November 2, 2026): whether the agent's first call thinks. Prefetching the claim, meaning doing the opening lookup in advance, made that call think, and so did choosing Haiku 5.5; both pushed TTFT back. Across the Opus 5.5, Sonnet 5.5 and Haiku 5.5 settings tested, model size and effort barely mattered, and bigger pages of results did not seem to affect TTFT much.